To see the 4D Framework's Two Nested Loops play out in a creative project, learners follow Maya while she develops a mini-comic. Six moments are presented, and each calls for identifying which AI Fluency competency it shows before the nesting of the inner and outer loops is examined. AI Fluency for Creative Work on Claude Academy calls this activity "The Loops in Motion", Part I of the exercises in its lesson "The 4D Framework".